Tomasz, a freelance translator, wants Claude to read files from a document service that a colleague recommended. He has never used that service, and he wonders whether his Claude login is enough.

To add a connector, the link between Claude and an outside service, he needs two things. The first is a Claude account, signed in at claude.ai or in the Claude desktop app. The second is an account with the service he is connecting. That service is run by its provider, and the provider may require its own account or a paid plan, so Tomasz should check what the document service asks for. There is one shortcut: some connectors let a person sign up with their Claude account while connecting. If the connector he picks is one of those, he can sign up during the connection itself.